Halfway through connecting a warehouse inventory chatbot to Claude, an engineer reaches a step that asks who signs the tokens in its Amazon EKS pods. He has the cluster's name and nothing else.

For the EKS projected-token path of Workload Identity Federation, the signer is the cluster's OIDC issuer, and its URL is what gets registered as the federation issuer for the Claude API. Each EKS cluster has a unique issuer, so a URL taken from another cluster is the wrong value. The AWS CLI returns the right one:

```bash
aws eks describe-cluster \
  --name <cluster-name> \
  --query "cluster.identity.oidc.issuer" \
  --output text
```

The output looks like `https://oidc.eks.us-west-2.amazonaws.com/id/6FA42E7BFDE8549CB...`. He registers that URL as `issuer_url` in discovery mode, since EKS issuers expose a public JWKS endpoint. It must exactly match the `iss` claim in the pod's token, and each additional cluster needs its own registered issuer.